# Troubleshooting: a method or module is missing from the Rust `anthropic` crate

**Symptom.** Code written for the Anthropic Rust SDK (public beta) doesn't compile because a method or module can't be found.

**Likely cause.** Parts of the crate are available only when a Cargo feature is on. Look up the missing item below.

**`client.organization()`, `client.beta().organization()` or `client.beta().compliance()`.** These belong to the Admin API and need `admin`, which is not a default feature.

```sh
cargo add anthropic --features admin
```

**`agents`, `sessions`, `environments`, `deployments`, `deployment_runs`, `vaults`, `memory_stores`, `dreams` or `tunnels` on `client.beta()`.** These Managed Agents methods come from `managed-agents`, which is on by default. Check whether the crate was added with `cargo add anthropic --no-default-features --features rustls,log`, a command that turns the feature off so that the build takes less time and memory. Add `managed-agents` back to restore them.

**A cloud platform client.** Each platform has its own feature:

- `vertex`: `platforms::vertex`, for Vertex AI
- `google-cloud`: `platforms::google_cloud`, for Claude Models on Google Cloud
- `aws`: `platforms::aws`, for Claude Platform on AWS
- `bedrock`: the Amazon Bedrock clients, in `platforms`
- `foundry`: `platforms::foundry`, for Claude in Microsoft Foundry

`vertex-no-google-auth` and `google-cloud-no-google-auth` also provide the Google clients, but without the google-cloud-auth crate, so your program has to supply the access tokens.

**`Messages::parse`, `JsonOutputFormat::for_type`, `Tool::for_type` or `Tool::strict_for_type`.** Enable `schemars`, which derives JSON schemas from Rust types. The first two serve structured outputs and the other two serve tools. The same methods exist on `BetaTool` and the other beta types.

**`transport::mock`, `Message::mock` or `beta().webhooks().sign`.** Enable `test-util`, the feature for testing code that calls the API.